**One of our Helm-installed Claude Enterprise MCP tunnel pods has been sitting under `2/2` for a while, and a different, healthy pod has an old `at capacity` message. Which one matters?**

The pod under `2/2` does. List the pods with:

```bash
kubectl -n mcp-tunnel get pods -l app.kubernetes.io/component=gateway
```

Every pod should show `2/2` under `READY`, and becoming Ready takes at least one connection. Treat a pod that stays below `2/2` as a rollout that doesn't finish, and follow that troubleshooting case. An older `at capacity` line from a pod showing `2/2` needs no capacity troubleshooting, although any other `at capacity` line does. Replace `mcp-tunnel` if your install has another name. For research preview tunnels, this applies on release 3.0.0 or later.